After a customer connects their billing, a fitness-studio scheduling assistant displays only "Check your inbox for confirmation." Several studios say that no message came, and they aren't sure that the connection worked.

The assistant relies on Linked billing, the beta Claude Platform OAuth feature through which a customer's Claude organization pays for an app's Claude API usage. Anthropic does email customers when linking completes, when a connection ends in certain ways, and at 80 percent of a spend cap and at the cap. It doesn't guarantee that any of these is sent or delivered, and some organizations get no emails at all. The approval flow also returns the browser to the app with no confirmation screen. The developer should have the product itself show customers that they're linked, and should tell a customer directly whenever the app unlinks them.